Once in a while, a solar installer's quoting service crashes on a 400 just after sending a panel price back to its Claude Managed Agents (beta) agent. The price lookup is a custom tool, executed by the service's own code, and threads of a dynamic workflow run call it.

Answer an `agent.custom_tool_use` whose `evaluated_permission` is `allow` when it arrives. The server can refuse an answer that comes after it archived the call's thread, so a 400 should be logged and the loop should go on. In the Python SDK, where `call_tool` is the service's own function returning text:

```python
case "agent.custom_tool_use" if event.evaluated_permission == "allow":
    result = call_tool(event.name, event.input)
    try:
        client.beta.sessions.events.send(
            session.id,
            events=[{
                "type": "user.custom_tool_result",
                "custom_tool_use_id": event.id,
                "content": [{"type": "text", "text": result}],
            }],
        )
    except anthropic.BadRequestError as error:
        print(f"Answer to {event.name} refused: {error.message}")
```

Other `evaluated_permission` values need different handling.